**How to Add, List, Read, Change and Remove a Session Resource with the Claude API Beta**

These steps give the HTTP method and path for each session resource operation in the Claude API beta. In the paths, `{session_id}` stands for the session's identifier and `{resource_id}` stands for the identifier of one resource in that session.

1. To add a resource to a session, call Add Session Resource by sending a POST request to the session's resources path.

   ```
   POST /v1/sessions/{session_id}/resources
   ```

2. To see the session's resources, call List Session Resources. The path stays the same as in step 1, and the method changes to GET.

   ```
   GET /v1/sessions/{session_id}/resources
   ```

3. To retrieve a single resource, append its identifier to the path and send GET. This endpoint is Get Session Resource.

   ```
   GET /v1/sessions/{session_id}/resources/{resource_id}
   ```

4. To change that resource, call Update Session Resource, which uses POST on the path that includes the resource identifier.

   ```
   POST /v1/sessions/{session_id}/resources/{resource_id}
   ```

5. To remove the resource, call Delete Session Resource with the DELETE method.

   ```
   DELETE /v1/sessions/{session_id}/resources/{resource_id}
   ```

Steps 1 and 4 both use POST, so the path decides which operation is called. A POST that ends at `/resources` adds a resource, while a POST that ends with `{resource_id}` updates one. Steps 2 and 3 divide the same way for GET: the shorter path lists resources and the longer path retrieves one.